With three test suites in flight, a weather app's Python agent waits for the slowest one before telling Claude anything. Its loop for async tools on the Claude Messages API keeps a dict, `running`, that maps each `tool_use_id` to a future. `futures.wait` with `FIRST_COMPLETED` returns once any call finishes or the timeout passes:

```python
futures.wait(running.values(), timeout=seconds, return_when=futures.FIRST_COMPLETED)
results = []
for tool_use_id, future in list(running.items()):
    if not future.done():
        continue
    del running[tool_use_id]
    error = future.exception()
    if error is None:
        results.append({"type": "tool_result", "tool_use_id": tool_use_id,
                        "content": future.result()})
    else:
        results.append({"type": "tool_result", "tool_use_id": tool_use_id,
                        "content": f"{type(error).__name__}: {error}",
                        "status": "failed"})
```

Each done future leaves the dict and becomes a `tool_result`, built from `future.result()` on success or from `future.exception()` on error. Unfinished calls stay in `running`.